# Code review: treating `subtype="success"` as proof of success

**Project:** a script built on the Python Agent SDK (`claude-agent-sdk`). `message` is the `ResultMessage` that ends a turn.

```python
def handle(message):
    if message.subtype == "success":
        return message.result
    raise RuntimeError(message.errors)
```

**Finding.** The `raise` path correctly covers the four error subtypes (`"error_during_execution"`, `"error_max_turns"`, `"error_max_budget_usd"` and `"error_max_structured_output_retries"`), where `is_error` is always `True`. All subtypes share one flattened dataclass, and fields that don't apply are `None`. The bug is in the first branch: `is_error` can be `True` on `"success"` too, in three cases that `stop_reason` separates.

1. `"refusal"` means the model declined to respond. The refusal text is in `result`, or in the preceding `AssistantMessage` if `result` is empty.
2. `"tool_deferred_unavailable"` means a deferred tool, one whose call was left pending, was missing when the session resumed, for example because its MCP server wasn't connected. By default the call remains pending. Restore the tool and resume without a prompt, and the call runs first. A prompt, whether passed with the resume or sent afterward, by default doesn't reach Claude. Continuing without the tool requires dropping the call.
3. Any other value means Claude Code reported an error, such as an API error, in place of a model response. `terminal_reason` gives the cause, `result` the message, and `api_error_status` the HTTP status when the API returned one. Because `result` can be empty, also inspect the preceding `AssistantMessage`.

**Suggested revision:**

```python
def handle(message):
    if message.subtype != "success":
        raise RuntimeError(message.errors)
    if not message.is_error:
        return message.result
    if message.stop_reason == "refusal":
        raise RuntimeError(f"refused: {message.result}")
    if message.stop_reason == "tool_deferred_unavailable":
        raise RuntimeError("deferred tool unavailable on resume")
    raise RuntimeError(
        f"{message.terminal_reason} {message.api_error_status} {message.result}"
    )
```